"Smart and analytical, like it's actually thinking" was how one internal lawyer described the feel of Claude Opus 4.6's output after just one query, according to an Anthropic article dated February 9, 2026. The remark came from pre-launch testing in which experienced lawyers tried the model on legal tasks while it was also being run through BigLaw Bench, a benchmark for real-world legal work. The lawyer, the benchmark and the research team running the testing all belonged to Harvey.